**Switching off batches with `disable_parallel_tool_use`**

`disable_parallel_tool_use` turns off batching for Claude's browser use tool (`browser_toolset_20260801`). It sits inside the `tool_choice` object of a Messages API request, and with the value `true` Claude returns no more than one member call, such as a single `left_click`, in each turn. The setting suits an executor (the application code that drives the browser) that can run only one call for each round trip. Its price is a larger number of round trips for the same task.